# Partner branding in Claude Managed Agents: the principle and the specifics

Anthropic's branding guidance for partners who build on Claude Managed Agents, a beta feature, rests on one principle about identity. The partner's product should keep its own branding, and it should not appear to be Claude Code, Claude Cowork, or any other Anthropic product.

Nothing obliges a partner to mention Claude. Using Claude branding is a choice, and a product may ship with no reference to it. The specific rules take effect once the product does refer to Claude, and they come as a list of allowed forms and a list of forms that are not allowed.

The not-allowed list names four strings. A partner may not use "Claude Code" or "Claude Code Agent", and may not use "Claude Cowork" or "Claude Cowork Agent". The list also reaches appearance, excluding Claude Code-branded ASCII art and any visual elements that mimic Claude Code.

Consider a company that sells a bookkeeping agent named Ledgerline and runs it on Claude Managed Agents. It can leave the name as Ledgerline alone, or it can credit Claude with "Ledgerline Powered by Claude", following the allowed pattern "{YourAgentName} Powered by Claude" for partners with an existing agent name. Renaming the product "Claude Cowork Agent" is not an option, and neither is restyling it to resemble Claude Code.

When a case is unclear, questions about branding compliance go to the Anthropic sales team at https://www.anthropic.com/contact-sales.